**How to trace a backend bug with console.log**

These steps follow the Debugging Guide for Autonomous Development, a prompt written for the coding agent in the archived repository anthropics/riv2025-long-horizon-coding-agent-demo.

**1. Reproduce and narrow down.** Confirm that the issue can be triggered reliably, and record the exact steps in `claude-progress.txt`. Decide whether it is a frontend, backend or integration problem, find the component or file involved, and use `git log --oneline` to locate the last working state.

**2. Log what arrives.** When an API isn't responding, print the request:

```javascript
console.log('[Endpoint] Request received:', {
  method: req.method,
  url: req.url,
  body: req.body,
  headers: req.headers
});
```

If database operations are failing, log each query before it executes, check the connection status, and verify that data types match the schema.

**3. Follow the data.** Log at input, processing and output:

```javascript
console.log('[Component/Function] Input:', { param1, param2 });
console.log('[Component/Function] Processing:', intermediateResult);
console.log('[Component/Function] Output:', finalResult);
```

The guide names five places for logs: function entry points for inputs, before conditionals for decision data, after transformations for results, before returns for outputs, and catch blocks for errors. Each log should be descriptive and carry context, such as a bracketed label with the relevant values. The guide marks `console.log('here')` and `console.log(data)` as bad because they have no context.

**4. Avoid the guide's five anti-patterns.** Change one thing, test and repeat, instead of making multiple changes at once. Read the full stack trace instead of ignoring error messages. Confirm with logs or tests instead of assuming. Ask "why" until the root cause appears instead of fixing symptoms. Commit working states before risky changes instead of skipping git commits.